**Specification: a state machine for raw Claude thinking streams**

This specification is for a direct integration that parses server-sent events from the Claude Messages API when a request enables adaptive thinking with `"display": "summarized"`. Anthropic's client SDKs are the recommended way to stream; a direct integration handles the events itself.

**Reference sequence.** A shortened `claude-opus-5-6` response in which Claude thought produces these events in order:

1. `message_start`
2. `content_block_start`, type `thinking`, index 0
3. `content_block_delta` with a `thinking_delta`
4. `content_block_delta` with a `signature_delta`
5. `content_block_stop` for index 0
6. `content_block_start`, type `text`, index 1
7. `content_block_delta` with a `text_delta`
8. `content_block_stop` for index 1
9. `message_delta` with `stop_reason` `end_turn`
10. `message_stop`

**Rule A: the thinking state is optional.** Under adaptive thinking, whether to think is Claude's decision, so a valid stream may contain no thinking block. The machine must accept a text block without a thinking block before it.

**Rule B: when thinking occurs, it comes first.** A thinking block that is present streams before the text.

**Rule C: choose the state from the block type.** On each `content_block_start`, read `content_block.type` and store the empty block as the initial value. A thinking block starts as `{"type": "thinking", "thinking": "", "signature": ""}` and a text block as `{"type": "text", "text": ""}`. If the request also offers tools, a `tool_use` block starts with its `id` and `name` known and `"input": {}`. Blank fields at this stage are normal, because later deltas supply the values.

**Rule D: tolerate extras.** `ping` events may appear anywhere, and unknown event types must be handled gracefully.